While debugging a billing integration, Aisha wants to know how the login that Claude Tag stores for the billing service authenticates. She expects to find the token next to the header name and wonders whether the response is cut off when she doesn't.

The response is complete. The beta Get Bundle Credential endpoint of the Claude API reads one credential, a secret that a Bundle holds for an outside service, and returns no secret. Its example response has this `auth` object:

```json
"auth": {
  "headers": [
    {
      "name": "Authorization"
    }
  ],
  "type": "bearer"
}
```

From an object like this, Aisha learns the auth type, `bearer`, and the header's name, `Authorization`. The header entry has a name only, with no value beside it.